**I've restarted Claude Desktop, updated it, and signed out and back in, and the Code tab still misbehaves. Is there a way to reach support, or do I have to go hunting online?**

Support is reachable from inside the app. When troubleshooting steps haven't fixed a Claude Desktop problem, open Help → Get Support in the desktop app. You can also go straight to the Claude support center in a browser at https://support.claude.com/. Whichever route you take, include your desktop app version, your operating system, the exact error message, and relevant logs in the report.